**Q: Installed employment-legal. What do I run first?**

Run the cold-start interview, which is the setup step for Anthropic's Employment Counsel Plugin from the anthropics/claude-for-legal repository:

```
/employment-legal:cold-start-interview
```

It asks which states and countries you have employees in, reads your handbook and three recent termination memos, and builds a jurisdiction-aware escalation table. In this way the plugin learns both your jurisdictional footprint and your escalation rules.

The resulting configuration is stored here:

```
~/.claude/plugins/config/claude-for-legal/employment-legal/CLAUDE.md
```

That file survives plugin updates, so installing a newer version does not erase your configuration.